Verifying cache hits for Claude API prompt caching is done on the response side. A script that sent `cache_control` (the caching marker) in a raw HTTP request to the Messages endpoint reads two values out of the returned JSON, using `jq` because `grep` and `sed` break on quotes, escapes or multi-line content:

```bash
created=$(echo "$response" | jq -r '.usage.cache_creation_input_tokens')
read_back=$(echo "$response" | jq -r '.usage.cache_read_input_tokens')
```

Both values sit under `usage`, and their names are `cache_creation_input_tokens` and `cache_read_input_tokens`.